Suppose an administrator of a Claude Platform organization wants to check the rate limits configured for the organization and its workspaces, then set a limit on one workspace. Both the reading and the setting belong to the Rate Limits API. If the question is instead how widely developers have adopted Claude Code and how productive they are, the tool is the Claude Code Analytics API.